**What do I need before I can send my first request to the Anthropic API?**

*I'm completely new to this. I want to call Claude from my own code. Is there some kind of password or login my program needs?*

Your program needs a secret API key. Requests to the Anthropic API depend on having one, and you create it yourself in the Claude Console. Sign in to the Console, or create an account if you don't have one, then go to the API keys page and click Create key.

Two things catch beginners. The Console displays the full key only once, so copy it as soon as it appears. And the key alone isn't enough if your account has no credit: requests fail until you add some on the Billing page.